**Q: I work in biology and spend half my day in PubMed and UniProt. Can Claude reach those databases for me?**

Yes, through Anthropic's life sciences plugins, which you add to Claude. In its December 15, 2026 announcement about Claude Science, Anthropic recommended these plugins for life sciences research and said that they connect Claude to databases like PubMed, UniProt, and GEO. Both of the databases you mention are on that list. Anthropic offered the three names as examples of what the plugins connect to.